Good means reconciled, warn means skipped, and critical means unresolved. Those three status pills, one label per row, mark the state of each entry in a table of reconciliation results and flagged items whose amounts use tabular-nums. The table is part of the HTML artifact that Claude is instructed to render at the end of close-month, the month-end skill in Anthropic's Small Business plugin.